`--type`, `--order`, and `--max-items` are the CLI flags for listing session events in Claude Managed Agents (beta). They stand in for the parameters `types`, `order`, and `limit`. Two of the flags differ in more than punctuation: the type filter is singular, and the limit is called `--max-items`. In C# and Go the same parameters are capitalized, and curl adds brackets to the type filter.

```text
CLI:     --type    --order   --max-items
C#, Go:  Types     Order     Limit
curl:    types[]   order     limit
```